An inventory dashboard written in TypeScript holds no Claude API key of its own, because a proxy adds the credential to each request on the way out. With v0 of the Anthropic TypeScript SDK, the developer signaled this by setting `"X-Api-Key": null` in `defaultHeaders`. That line no longer does the job after the upgrade.

Version 0 of `@anthropic-ai/sdk` accepted either `"X-Api-Key": null` or `Authorization: null` as the way to say that the client has no credential. Version 1, which uses Claude API version `2026-10-21`, accepts only `Authorization: null`:

```typescript
// Before (v0 only)
const client = new Anthropic({ defaultHeaders: { "X-Api-Key": null } });

// After
const client = new Anthropic({ defaultHeaders: { Authorization: null } });
```

The developer should also check the proxy. Version 1 sends API keys as `Authorization: Bearer <key>`, so a proxy that reads or sets `X-Api-Key` should change to use `Authorization`.